The Borders plugin, according to its listing in the Claude marketplace, covers four things: the waits at borders and airports right now, the waits in a usual week, when to leave, and which crossing to take. The listing puts this in one line: "Border and airport waits now, the usual week, when to leave and which crossing to take."